`anthropic.BetaMessageBatchNewParams` is the struct that creates a beta-enabled Message Batch (Messages API requests processed asynchronously) in the Claude Go SDK. It is passed to the `client.Beta.Messages.Batches` service and carries a `Betas` field of type `[]anthropic.AnthropicBeta`, where each entry is the name of a beta to switch on.

```go
params := anthropic.BetaMessageBatchNewParams{
    Betas: []anthropic.AnthropicBeta{"output-300k-2026-03-24"},
}
```

The beta shown here lifts the `max_tokens` cap to 300,000 on supported models, a group that leaves out Claude Opus 5.6 and Claude Sonnet 5.6.